Adoption metrics and satisfaction scores are two of the four dimensions of pilot success metrics in Anthropic's Enterprise AI Transformation Guide. Adoption metrics track how many users engage with AI tools and how frequently, for example through daily active users, feature utilization rates and session frequency across different departments. Satisfaction scores capture user experience and identify areas needing improvement through Net Promoter Scores (NPS), task difficulty ratings and willingness to recommend the tool to colleagues.